**Q: I mostly work on Shopify projects. Is there an official plugin from Shopify itself in the claude.com marketplace, or only third-party ones?**

Shopify has one of its own. It is called Shopify AI Toolkit, and it is listed in the plugin marketplace on claude.com at https://claude.com/marketplace/plugins/shopify-ai-toolkit. The plugin provides 18 development skills, all aimed at building on the Shopify platform. To find it, look for the name Shopify AI Toolkit among the marketplace's plugins. One plugin carries the whole set of 18 skills.